**How Claude Code asks a gateway for a one-hour cache**

After a developer opts in to a one-hour prompt cache lifetime, Claude Code requests it with the `ttl` field in `cache_control` on all three gateway connection methods. That field travels without a beta value in the Amazon Bedrock or Agent Platform format and with Claude apps gateway sign-in. Gateways that accept the Anthropic Messages format have an extra duty: the `anthropic-beta` header holds a companion value they have to pass upstream, named `extended-cache-ttl`.